The `tools` argument of `client.messages.stream()` in the Anthropic Python SDK is where web search is attached to a streaming Claude Messages API request. The call is opened in a `with` block on an `anthropic.Anthropic()` client, with `model`, `max_tokens` and `messages` passed next to the tool list. Looping over `stream.text_stream` then prints the reply from Claude Opus 5.6 (`claude-opus-5-6`) piece by piece.

```python
client = anthropic.Anthropic()

with client.messages.stream(
    model="claude-opus-5-6",
    max_tokens=1024,
    tools=[{"type": "web_search_20250305", "name": "web_search", "max_uses": 5}],
    messages=[
        {"role": "user", "content": "What is the weather like in New York City today?"}
    ],
) as stream:
    for text in stream.text_stream:
        print(text, end="", flush=True)
```